**Q: I'm curious about the stalled cases. What does Claude Tag do in Shahboz Ibragimov's workflow when it can't move until a customer or another team answers?**

It sets itself a reminder to check back on a set day. Claude Tag is Claude working as a member of a Slack workspace, and Ibragimov, a business development representative on Anthropic's Japan team, described this behavior on October 16, 2026. In his example, Claude set a reminder for Tuesday to check whether the customer had replied and whether the deal desk had answered the ticket. When a reminder comes due, Claude checks and posts where things stand in the same Slack thread. If someone needs a nudge, Claude drafts the message and tags Ibragimov, who sends it.